**The `UserToolConfirmation` echo (Managed Agents, Rust)**

`UserToolConfirmation` is the stream event in which the server repeats a confirmation back to the client. In Claude Managed Agents (beta), it is the signal to execute a custom tool call that had `evaluated_permission` of `Ask`. The client keeps each call it allowed in a map keyed by ID, and it runs one only if the echo's `tool_use_id` matches a stored call and its `result` is `Allow`.

```rust
// Event = BetaManagedAgentsStreamSessionEvents
// Decision = BetaManagedAgentsUserToolConfirmationResult
// approved: HashMap of allowed calls; run executes the tool and sends its result
Event::UserToolConfirmation(echo) => {
    if let (Some(call), Decision::Allow) = (approved.remove(&echo.tool_use_id), echo.result) {
        run(&call.id, &call.name, &call.input).await?;
    }
}
```